Closing a laptop does not stop a task that was begun on a phone, since the work continues in the cloud. From any location, the person who assigned it can look in on progress, change its direction or review what came out. Anthropic describes this ability to assign Claude tasks from a phone on its Claude product overview page, with an opt-in for Enterprise plans and automatic availability on Pro, Max, Ultra and Team.